"Should we build all of this ourselves?" asks the lead of a team making a warehouse stock assistant on the Claude API. The backlog has three home-made components: a parser that coaxes Claude's replies into a fixed data shape, glue code that lets Claude look up stock levels, and a script that trims chats when they grow long.

The Claude Platform Features overview is the place to check first. It is the catalog of all Claude capabilities, and three of the areas that it covers line up with the backlog. Structured outputs correspond to the parser, tools correspond to the stock lookup, and context management corresponds to the trimming script. Those three are only examples, since the catalog lists more.

The team can browse the Features overview item by item before scheduling the work. It is a suggested stop once a developer is comfortable with Messages API basics.